`oncall-setup`, the guided setup in Anthropic's On-Call Kit (GitHub repository anthropics/oncall-kit), generates `STACK.md` during Phase 0, which is called Discover. It works from the template at `templates/STACK.md`. The resulting file maps each capability that the kit's skills refer to, such as `metrics` or `pager`, to the tool connection behind it. The template's header comment says to regenerate the file when connections change.